**Auto-update is on, so why is my private-registry plugin sitting in the Errors tab instead of updating?**

Auto-update doesn't cover a plugin whose entry has a `headersHelper`, the command that prints HTTP headers for the archive download. During a background auto-update, Claude Code doesn't run that command or download the archive. It lists the plugin in the `/plugin` Errors tab so that you know to update it yourself, and the plugin stays at its installed version until you do.

The same listing appears at session start for a plugin whose archive was never downloaded. In either case, handle the plugin by itself, from its own view in `/plugin` or from your shell with `claude plugin install` or `claude plugin update`, and accept the command when it's shown.